**One repo of ours calls Claude from both branch pushes and environment deployments. A single `ref:refs/heads/main` prefix can't describe both. When is a wildcard justified?**

Your situation is the one it's meant for. The last segment of a GitHub Actions token's `sub` claim depends on the event: it takes the form `ref:...`, `environment:...` or `pull_request`. When one Anthropic federation rule (the Workload Identity Federation resource that decides which runs can authenticate to the Claude API) has to match several event types from the same repository, loosen `subject_prefix` and pair it with a `claims.ref` constraint:

```json
"match": {
  "subject_prefix": "repo:your-org/your-repo:*",
  "audience": "https://api.anthropic.com",
  "claims": {
    "repository_owner": "your-org",
    "ref": "refs/heads/main"
  }
}
```

Outside that case, skip the wildcard and keep the rule as specific as the workload allows.